**Who pays for Claude Code fast mode on a subscription, and where can I see the amount?**

That depends on the plan. With Pro, Max, or Ultra, the cost comes out of your own usage credits, the billing that applies beyond your plan's included usage. On claude.ai, open **Settings > Usage** and look at the **Usage credits** section, which shows your usage-credit spend for this month. Fast mode is part of that total but has no line of its own, so you can't isolate it there.

On Team and Enterprise, the organization covers your fast mode usage from its usage credits. You can see your own usage-credits spend by running `/usage` in Claude Code.